Role prompting in the Claude API means assigning Claude a role through the system prompt. Its effect on current Claude models, including Claude 4.6 and later models and Claude Haiku 4.5, is to focus behavior and tone on the developer's use case. The role does not need to be long. A single sentence is enough to make a difference, for example "You are a helpful coding assistant specializing in Python."